**Troubleshooting: a TypeScript project stops working after moving from the Claude Code SDK**

**Symptom.** A TypeScript project was written for the Claude Code SDK. After the team switches to the Claude Agent SDK, code that used to work no longer does.

**Likely cause.** The Claude Code SDK is now the Claude Agent SDK, and the move between them includes breaking changes. Code written for the older name may depend on something that changed.

**Check the package.** On npm, the TypeScript Claude Agent SDK is `@anthropic-ai/claude-agent-sdk`. If the project does not have it yet, install it:

```sh
npm install @anthropic-ai/claude-agent-sdk
```

**Work through the migration guide.** Anthropic gives the details of the breaking changes at https://docs.claude.com/en/docs/claude-code/sdk/migration-guide. Compare the failing code against the changes described there.

**If the guide does not explain the failure.** Two channels are available, and they serve different purposes.

- To get help from other people, join the Claude Developers Discord at https://anthropic.com/discord. It connects developers who build with the Claude Agent SDK, and it is a place to get help, share feedback, and discuss projects with the community.
- To report a defect in the SDK, file a GitHub issue in the `anthropics/claude-agent-sdk-typescript` repository. That issue tracker also takes feature requests, so it is the right destination when the problem turns out to be something the TypeScript SDK does not yet offer.